A developer at a magazine publisher saves nightly copies of Anthropic's staff-access events and compares them with a homemade diff script, hoping to notice if an entry is ever changed or removed.

Claude Platform has a mechanism for this. Access Transparency records human views of covered content by Anthropic personnel on the Compliance API Activity Feed, and each organization's record can be checked through its transparency log, which is in beta. The log is an append-only, signed record of Access Transparency events. Each event recorded after the log is created is also committed to it.

Verification uses inclusion proofs and consistency proofs, which the customer checks on their own infrastructure, independently of Anthropic's serving systems. To establish that the record has not been altered, she verifies the publisher's transparency log by checking those proofs on the publisher's own machines.